The connection to Amazon Bedrock is set up in a Java tool that writes morning announcements for a school. The developer's next step is to ask Claude Opus 4.6 something and print only the words of its reply.

With Anthropic's Java SDK, build a `MessageCreateParams` holding the model, the token limit and the user message, then pass it to `client.messages().create(params)`. The reply's `content()` holds blocks, and `flatMap` over `block.text().stream()` keeps the text ones.

```java
AnthropicClient client = AnthropicOkHttpClient.builder()
    .backend(BedrockBackend.fromEnv())
    .build();

MessageCreateParams params = MessageCreateParams.builder()
    .model("us.anthropic.claude-opus-4-6-v1")
    .maxTokens(1024)
    .addUserMessage("Hello!")
    .build();

client.messages().create(params).content().stream()
    .flatMap(block -> block.text().stream())
    .forEach(textBlock -> IO.println(textBlock.text()));
```

Models numbered 4.6 or lower don't support API version `2026-10-21` on Bedrock's `bedrock-runtime` endpoint. The latest SDK sends that version by default and the request can return a 400 error, so pin the last major SDK version before it.